**I'm porting a Claude script from Ruby to Rust. Do I have to recreate the loop that picks out text blocks from the response?**

You can drop it. The Anthropic Rust SDK offers `message.text()` on a Messages API response, so printing Claude's reply takes one line:

```rust
let message = client.messages().create(params).await?;

println!("{}", message.text());
```

The quickstarts for Java, PHP and Ruby take another route: they go through the reply's content blocks one at a time and select those containing text. Ruby filters with `block.is_a?(Anthropic::Models::TextBlock)`, PHP checks `$block instanceof TextBlock`, and Java calls `block.text().ifPresent(...)` on each entry of `message.content()`. The Rust quickstart contains no such loop and reads the text straight from the message.